**Letting IT staff handle sign-in settings**

A manufacturer is opening a new office. Its systems engineer, Kwame, must add the office's network addresses to the allowed list in Claude, and his junior colleague only needs to check how company login is configured. Neither is an Owner.

The Identity & Access admin permission in a Claude Enterprise custom role covers both. At View, it shows SSO and SAML configuration, verified domains, domain memberships, the IP allowlist, session settings, group definitions, role definitions, and provisioning settings. At Manage, it allows editing SSO, managing domains, editing the IP allowlist and session settings, creating and editing groups and roles, and configuring provisioning.

Kwame's role gets "Can manage" and his colleague's gets "Can view," with both members set to "Custom." Manage lets members expand their own access, so it belongs with trusted security and IT administrators like Kwame.